A developer is designing a tool in which users describe an automation once and it then runs continually. Building the automation is a complicated job, while running it has to be quick. He wonders whether one model should do both.

Pelanor planned to split the work. Its Agent Composer, part of its Claude-based cloud cost platform, lets customers define monitoring goals in plain English and has Claude create the complete automation. According to Anthropic's case study, which described the feature as launching in August, Agent Composer would use Claude Opus for complex workflow creation and then faster models like Haiku for real-time execution. The order is build first with Claude Opus, then run with a faster model. The case study stated this as Pelanor's plan and named the model families without version numbers.